**For a slide-in that goes slightly past its mark, `ease_out` is the right setting in slack-gif-creator, yes?**

Not for an overshoot. Anthropic's slack-gif-creator skill uses `easing='ease_out'` when a slide should come to a smooth stop, and `easing='back_out'` when it should overshoot. In both cases the object starts outside the frame bounds and ends at its target location, with `interpolate()` from `core.easing` computing the position along the way. The call takes this shape, with `t` as progress from 0.0 to 1.0:

```python
from core.easing import interpolate

y = interpolate(start=0, end=400, t=t, easing='back_out')
```

Replace `start` with an off-screen position and `end` with the target. Swap in `ease_out` if you decide that you prefer the plain smooth stop.